**Is anything screening what agents send each other?**

*Claude Code, auto mode on. Are inter-agent messages checked before they land, or do they go straight through?*

They're checked first, with exceptions. In auto mode, a Claude Code permission mode, the classifier looks at messages sent with the `SendMessage` tool ahead of delivery. Ordinary text isn't the only thing in scope: structured protocol messages, for instance a shutdown request, go through the review as well. If the classifier blocks a message, the recipient never gets it.

Coverage isn't total, though. Certain messages bypass the review, so find out which ones do before you depend on it. This matters for agent teams, the experimental, off-by-default feature where teammates message one another directly.